# Permission Modes in Claude Code

Claude Code does its work by editing files and running commands in your project. A *permission mode* is the setting that decides how much oversight you keep while that happens. You move between the modes by pressing Shift + Tab, which cycles through them.

**Manual mode** keeps the most oversight in your hands. Each time Claude wants to edit a file or run a command, it stops and asks permission. A developer who wants to stay in the loop at every step can do so in this mode.

**Auto-accept mode** approves one group of actions automatically and still asks about the rest. File edits go through without a prompt, and so do common filesystem commands like `mkdir`, `mv`, and `rm`. Other commands still require your permission. Note that `rm` is on the automatically approved list, so this mode covers more than changes to file contents.

**Auto mode** removes routine permission prompts. In their place, a background safety check screens most actions, though not all of them. When something is blocked, Claude usually finds a safer approach or asks you for the go-ahead.

| Mode | File edits | Commands |
|---|---|---|
| Manual | Asks each time | Asks each time |
| Auto-accept | Approved automatically | Common filesystem commands approved; others ask |
| Auto | No routine prompts | No routine prompts; background check screens most actions |

None of the three is the correct or incorrect setting. The choice among Manual, Auto-accept, and Auto comes down to the level of oversight you are comfortable with.